**Q: I never told the QuickDesign agent how my video segments should cut together. What will it offer me?**

If you haven't named a transition style, the QuickDesign skill (anthropics/claude-plugins-community) has Claude ask "How should the segments cut together?" with three options.

Single reference is the recommended one. It uses the same source image for every segment, is the cheapest, and is the default for plain UGC.

Angle-cut adds a banana edit (a Nano Banana image edit) per segment to create new angles, at +12-48 credits per edit.

Framing progression moves wide → medium → close, with a banana edit only for the macro middle segment. The skill says to use it for product reveals.